**Q: When the rfq-to-quote skill in Claude for Manufacturing pulls job history, what happens if several recorded actuals are nearly identical?**

All of them get flagged. In Anthropic's Claude for Manufacturing plugin, step 6 of the `rfq-to-quote` skill, which takes a request for quote (RFQ) through to a drafted quote, gathers cost history, comparables, routings and operation actuals through the `data-consolidate` skill and the plant's ERP. That step includes a backflush check. Under it, actuals that agree within 1% are labelled `probable_standard`, and the label goes on every one of them, not only on the one that happens to equal the routing. The skill tells Claude to load `../data-consolidate/SKILL.md` before running the step.